A chess-training site logs everything its analysis agent does. The developer searches the log for some special "memory" entry to confirm that a player's opening notes were read, and finds none.

On the Claude API, Claude Managed Agents treats an attached memory store (beta; text documents that persist across sessions) as a directory in the session's sandbox. The agent opens and edits it with the standard agent toolset, which must be enabled when the agent is created. In the event stream, those reads and writes are ordinary `agent.tool_use` and `agent.tool_result` events for whichever tool touched the mount, so those are the entries to inspect.

A team deploying on Amazon Bedrock should expect a different mechanism. No directory is mounted there; the agent reaches a store through memory tools that the service runs, and setup follows AWS's documentation.